**We're moving a Managed Agents agent with MCP servers from an open environment to a deny-by-default one. What must change so sessions still start?**

The new environment has to allow those servers. Under `limited` networking in Claude Managed Agents (beta), there are two ways to do it. Setting `allow_mcp_servers: true` permits the agent's configured MCP server endpoints without listing any of them. Alternatively, add each MCP server's domain to `allowed_hosts`.

```json
{
  "networking": {
    "type": "limited",
    "allow_mcp_servers": true
  }
}
```

The flag defaults to `false`, so doing neither is easy to miss. In that case, creating a session for an agent that declares those servers fails with a 400 that names the blocked hosts. If you choose `allowed_hosts`, the listed hosts also become reachable by `web_search` and `web_fetch`.